`Task` is the tool through which a main agent invokes a sub-agent (a worker defined with `AgentDefinition`) in the Claude Agent SDK for Python. A call names the worker and passes it a prompt:

```python
Task(subagent_type="researcher", prompt="...")
```

The SDK responds by starting a completely isolated conversation that uses the sub-agent's own system prompt, tool allowlist and model. The sub-agent runs to completion there, making its own tool calls in its own context. Only its final answer is returned to the main agent.